During a code review, Amara notices that a teammate's script logs the `id` field after removing a skill revision. The response also contains a second field with what appears to be the same value, and she wonders which one the script should rely on.

The script calls the Claude API's Delete Skill Version endpoint, `DELETE /v1/skills/{skill_id}/versions/{version}`, which returns a `DeletedSkillVersion` object. In that object, `skill_version_id` holds the ID of the deleted Skill Version. The `id` field is deprecated, always has the same value, and should give way to `skill_version_id`.

```json
{
  "id": "id",
  "skill_version_id": "skill_version_id",
  "type": "skill_version_deleted"
}
```

Amara can ask for a small edit that reads `skill_version_id` in place of `id`. Because the two fields always match, the logged value stays the same after the edit.